# Channel Target or Workspace Target? A Side-by-Side Comparison for Claude Tag

How far should a set of tools reach in Slack? In Claude Tag, the answer depends on where you attach the Bundle, a named set of access for Claude. Each attachment is a Bundle target, and the beta Claude Tag API (Claude Enterprise only) accepts a channel or a workspace as the destination.

| | Channel target | Workspace target |
|---|---|---|
| Where Claude can use the Bundle | That channel | Across the workspace, in public and private channels |
| `type` | `"slack_channel"` | `"slack_workspace"` |
| ID field | `slack_channel_id` | `slack_workspace_id` |
| ID prefix | `slch_`, which is not Slack's own channel ID | `slws_`, from List Slack Workspaces |

The Python call is the same for both, and only `target` differs:

```python
import anthropic

client = anthropic.Anthropic()

channel = {
    "type": "slack_channel",
    "slack_channel_id": "slch_011CZkZmRt4vNq8sHbYw2KdX",
}
workspace = {
    "type": "slack_workspace",
    "slack_workspace_id": "slws_011CZkZnWa7xPc3uJfZe5LgT",
}

target = client.beta.organization.claude_tag.bundles.targets.create(
    "capp_011CZkZjLP1cWxj5EtMmdgbq",
    target=channel,  # or target=workspace
)
```

Membership matters when you choose. Anyone in a channel can use that channel's Bundles through Claude, so a sensitive Bundle belongs only on private channels. A workspace target reaches the workspace's public channels too, which rules it out for such a Bundle.

Sometimes neither column applies. If all you want is to give Claude instructions in one channel or one workspace, edit that place's Claude Tag settings instead of attaching a Bundle. Organizations already on Terraform can also manage Claude Tag there.